`depth`, when passed to `client.beta.memory_stores.memories.list` in the Python SDK, bounds the tree walk of a hierarchical listing. It applies to Claude Managed Agents memory stores (public beta), which are collections of small text files addressed by paths like `/preferences/formatting.md`. Those paths form a tree, and a hierarchical listing reports its directory-like nodes as `MemoryPrefix` entries. `depth` works alongside `path_prefix`: the prefix chooses which part of the store is in scope, and `depth` limits how far the walk goes.